**Troubleshooting: Scholar Gateway Is Missing in Claude Code**

*Symptom.* You want to use Scholar Gateway by Wiley (Beta), the connector that gives Claude access to peer-reviewed research, but you cannot find it in Claude Code.

*Background.* Claude Code picks up Scholar Gateway from a connection made in Claude under the same Claude account. The checks below follow that chain in order.

**Check 1: Is the connector connected in Claude?** This step comes first. As an individual user, open Settings > Connectors in Claude, click "Connect", and follow the instructions to authenticate with your Wiley account.

**Check 2: Does your Wiley subscription allow AI access?** Existing subscribers to Wiley journals need to upgrade their subscription following a trial period. New subscribers need to subscribe, subject to a trial period.

**Check 3: Is Claude Code signed in to the same Claude account?** If it is using a different one, switch accounts with this command:

```
/login
```

**Check 4: Did you restart?** After signing in with the matching account, restart Claude Code.

**Check 5: Are you looking in the right part of the list?** Run the following command and look for the connector in the claude.ai section:

```
/mcp
```

If Scholar Gateway is not shown there, select "Show unused connectors" at the end of the claude.ai section. Seeing the connector in that section is how you confirm that it is available in Claude Code.